**Q: Does "Healthy" in the Claude Console's OpenTelemetry Delivery column mean nothing has failed lately? And what are the other labels?**

It means less than that: **Healthy** describes only the most recent delivery. The column shows one of four states for each destination, the OTLP endpoint that receives your Claude API spans:

- **Healthy:** the last delivery succeeded.
- **Failing:** the last delivery failed. Hover over the label for the error.
- **No data:** the API hasn't attempted a delivery yet.
- **Disabled:** the destination receives no spans. Hover over the label for the reason.

The displayed state can run up to a minute behind, so allow that long after sending a request. A destination that was just re-enabled can keep showing **Failing** with the old error until its next delivery.